**Kinds of `check` in clinical-note-extract**

The clinical-note-extract skill in Anthropic's anthropics/healthcare repository currently defines five kinds for `check`, the schema key that says how a value extracted from a clinical note is validated: `terminology`, `range`, `date`, `pattern` and `enum`. The set is open-ended. Adding a kind means adding a branch to the validation pass, and nothing changes in `rules.md`, the rules file that extraction workers follow, or in the worker's contract. A check names its kind like this:

```json
"check": {"kind": "date"}
```